To localize web search results, a Managed Agents agent on Amazon Bedrock can carry an approximate user location. The time zone is an IANA identifier, for example "America/Los_Angeles", stored in `timezone`. An uppercase two-letter ISO 3166-1 code goes in `country`, a region or state name in `region`, and a city name in `city`. The Anthropic Terraform provider surfaces these four strings as read-only attributes of the `anthropic_beta_bedrock_agent` data source, in the `user_location` block:

```text
tools.agent_toolset_20260401.configs.web_search.user_location
```